Mei builds an audit dashboard showing who triggered each call to an internal release API. Her rule is "no email address means a bot," and it has started labelling some real colleagues as automation.

For session tokens in a Claude Code self-hosted environment (public beta, Team and Enterprise plans), the creator's identity is in the `act` claim of the JWT in `CLAUDE_CODE_SESSION_ACCESS_TOKEN`. `act.sub` holds the Anthropic user ID in the prefixed form `user:<id>`. `act.email` holds the email address only when the surface that created the session recorded one, which is why Mei's rule misfires.

Sessions created by the organization's service identity carry an `agent:` subject instead. After verifying the token, Mei should treat a session as user-created only when `act.sub` has the `user:` prefix, and stop testing whether identity claims are absent.